**What if `package` arrives as a number, or not at all?**

*Curious about an edge case in Anthropic's Python async tool loop example for Claude. Does a `run_tests` call with a broken argument show up as running for a moment and fail later?*

No, it never reaches the running state. The `start_tests` function checks the input before it does anything else:

```python
package = tool_input.get("package")
if not isinstance(package, str):
    return {
        "type": "tool_result",
        "tool_use_id": tool_use_id,
        "content": "Missing input: package",
        "status": "failed",
    }
```

An absent key makes `package` equal `None`, and a number isn't a string either, so both cases take this branch. No work is submitted to the executor. The call's only result has `"status": "failed"` and the content `"Missing input: package"`.